**Q: Am I right that skill categories in the Zoom Contact Center API live under the skills path and get their own create, read, update and delete calls?**

Yes. The Contact Center endpoint inventory in the Zoom plugin, part of Anthropic's knowledge-work-plugins repository, places them at `/contact_center/skills/categories`. GET on that path lists skill categories (operation ID `listSkillCategory`), and POST creates one (`SkillCategoryCreate`).

A single category is addressed at `/contact_center/skills/categories/{skillCategoryId}`. GET reads it (`getSkillCategory`), PATCH updates it (`SkillCategoryUpdate`) and DELETE removes it (`SkillCategoryDelete`). The capitalization of these operation IDs is mixed: the two GET operations start with a lowercase letter, and the create, update and delete operations start with an uppercase one.